An open-source maintainer named Olek has a finished test report for his recipe-database tools sitting in a file. He glanced at the score and is unsure what else to do with it.

The report came from `scripts/evaluation.py`, and the evaluation guide of the mcp-builder skill in Anthropic's anthropics/skills repository makes reviewing it the last step of the workflow. The guide gives four purposes for the review: to see which questions passed or failed, to read the agent's feedback on the tools, to identify areas for improvement, and to iterate on the MCP server's design.

The guide measures an MCP server's quality by how well its schemas, descriptions and functionality let a language model with no other context answer realistic, difficult questions. Olek therefore notes the failed questions, reads what the agent said about his tools, and revises the server.